For portability, a Claude Code plugin's hooks should avoid hardcoded paths. When a hook configuration points at a file such as a validation script, the path is built on a variable:

```json
{
  "type": "command",
  "command": "${CLAUDE_PLUGIN_ROOT}/hooks/validate.sh"
}
```

The implementation workflow of the hook-development skill, in Anthropic's plugin-dev toolkit, applies this to every file reference and names `${CLAUDE_PLUGIN_ROOT}` as the variable to use.